The `## Plant context` template in the Claude for Manufacturing plugin shows profile version 2 and lists fourteen top-level fields: Profile version, Configured, Company, Sites, Connectors live, Connectors not live, Export folder, Export refresh, Standards certified to, Templates on file, Templates missing, Report depth, Rates and Gaps open. Each is a bolded bullet, as in the template's opening lines, which use an example company:

```markdown
## Plant context

- **Profile version:** 2
- **Configured:** 2026-09-08
- **Company:** Example Manufacturing
- **Sites:** Fairview (default) - Brantford
```